**Q: My understanding is that developers need full control of a Claude Security Project before they can kick off a fix. Is that right? I'd rather not hand that out widely.**

No, the Triage role is enough for that. A member with Triage on a Claude Security Project can view its findings (the vulnerabilities Claude has reported), update their status, and start fixes. Starting a fix means clicking "Fix" on a finding to open Claude Code for that vulnerability. Updating status means marking a finding as fixed or dismissing it, for example as a false positive or a duplicate. Managing the Project's settings and deciding who has access belong to the Full role, so you can keep that for fewer people. Assign Triage through the Project's Share button. Claude Security is a beta feature for Claude Enterprise accounts.